`tool_name` and `tool_info.type` are insufficient grounds for an allow verdict in Inference hooks, the Claude Enterprise feature that sends Claude's tool calls to an AI security server in tool call frames. A different tool may carry an identical name or the same type, such as `"third_party"`, and would pass a rule written on those values alone. Confirmation of a server's address comes from one combination only: an `origin` whose `verified_origin` is `true`.